**Q: Will my marketplace validation checks appear in the Compliance API activity feed?**

They won't. When you call the Validate Plugin Marketplace Repository endpoint (`POST /v1/organizations/plugin_marketplaces/validate_repository`) to test whether a plugin marketplace in a public GitHub repository would synchronize into claude.ai, nothing is written to the Compliance API activity feed. The call is a check that neither connects nor stores the marketplace, and you should not look for an entry about it on the feed afterwards.

This endpoint is part of the Plugins API, which Claude Enterprise organizations can use unless they have HIPAA readiness enabled.